In "Claude for nonprofits in action: getting started," a Claude Academy tutorial, Claude gathers information by asking questions. When the operations lead in the example asks it to learn where her organization keeps everything, Claude replies with a few quick rounds of questions. The map that Claude later saves to memory, a record of where the organization's things live, follows from that exchange.